**`max_tokens` and the ~21k streaming threshold (Anthropic Python SDK)**

`max_tokens` is the Claude Messages API parameter that limits how many tokens a response may contain. In the Anthropic Python SDK it also determines which kind of call is allowed: values above roughly 21k require streaming. A non-streaming request that aims for a very long reply therefore picks a number just under that threshold, such as 20000.

```python
response = client.beta.messages.create(
    model="claude-opus-5-6",
    messages=[{"role": "user", "content": prompt}],
    max_tokens=20000,  # Python SDK requires streaming for max_tokens above ~21k
)
```